Playbook positions, review framework, house style and supervision model are examples of questions that each claude-for-legal plugin keeps to itself. Facts about the company are handled differently: its name, practice setting, industry, what it sells, size, jurisdictions, regulators, risk appetite and escalation names go into one shared company profile, and Claude is told not to re-ask them when that profile already exists. The division is laid out in the `cold-start-interview` skill of legal-builder-hub, in anthropics/claude-for-legal.